The push-or-pull choice for Claude ticket routing depends on what APIs your support ticketing system provides. Push-based integration relies on the ticketing system sending webhook events to your routing service. Pull-based integration relies on your code retrieving the latest tickets from the system on a schedule. Each design needs something different from the ticketing system, so its available APIs determine the decision.